An engineer named Farid wrote up his research for the leadership team and got it back with questions. It opened with a page of history, used acronyms nobody outside his group knew, and saved its advice for the last paragraph. He wants to know what to cut.

The executive-briefing skill in Anthropic's claude-agent-sdk-demos repository, which turns research findings into executive-ready briefings, has a "Don't" list in its style guidelines. It tells Claude not to:

- use jargon or technical terms without explanation
- include lengthy background, which should be a link to an appendix instead
- bury the recommendation
- use passive voice
- include information that doesn't drive a decision

The jargon rule targets unexplained terms, so Farid can keep a technical word if he explains it. His history page moves to an appendix, and his advice comes out of the final paragraph.